The JSON array `["Hello", "World"]` corresponds to the Java expression `List.of("Hello", "World")`, and the object `{ "a": 1, "b": 2 }` corresponds to `Map.of("a", 1, "b", 2)`. In the Anthropic Java SDK for the Claude API, a single method performs both conversions, accepts simple values like `null`, `true`, `42` and `"Hello World!"`, and copes with arbitrary nesting. It is also the most straightforward option for the job: `JsonValue.from(...)`.

```java
import com.anthropic.core.JsonValue;
import java.util.List;
import java.util.Map;

// { "a": [1, 2], "b": [3, 4] }
JsonValue complexValue = JsonValue.from(Map.of("a", List.of(1, 2), "b", List.of(3, 4)));
```